Saving templates, learning from feedback and refining the structure around what decision-makers actually use are the three habits advised for improving comparable company analyses over time. The reasoning given is that the best such analyses evolve with each iteration. Both the advice and the claim behind it come from the closing lines of comps-analysis, a skill for Claude in the market-researcher plugin of Anthropic's financial-services GitHub repository.